**Q: Staging and production are separate workspaces for us on Claude Platform on AWS. Does a customer-managed key bind at the workspace level, and can both point to the same one?**

Yes on both counts. For customer-managed encryption keys (CMEK), the protected unit is the workspace on Claude Platform on AWS, on Claude Platform, and on Claude Models on Google Cloud (Anthropic managed). One key can serve several workspaces, so staging and production can share it.

Claude Enterprise works differently: its single key protects the whole organization. Also keep in mind that the product determines which data the key protects, so check the coverage for the product you're on.